Rafael manages a property-listing site and wants a batch of test inputs for his inquiry-reply prompt. He has been pasting each generated case back into his request so the next one won't be a near copy.

The Claude Cookbook recipe "Generate synthetic test data for your prompt template" does this bookkeeping in Python. After parsing a test case into `extracted_variables`, a dictionary from each template variable name to its generated value, it appends that dictionary to `USER_EXAMPLES`. That is the same list handed to `get_test_data`, the helper that requests a test case through the Claude API:

```python
USER_EXAMPLES.append(extracted_variables)
result = get_test_data(prompt_template, USER_EXAMPLES, planning_text)
```

When the list is not empty, the helper's prompt includes the examples and asks for a case from the same distribution that differs enough to add signal. To start over, Rafael resets the list with `USER_EXAMPLES = []`.